Building a Google Ads Search campaign from its keywords through to its ads and sitelinks is one task that can be done from a Claude chat. Launching a Meta Ads campaign aimed at sales, leads, traffic or messages is another. Both appear under "What people use it for" on the claude.com marketplace listing for the Windsor.ai for Paid Media plugin.